A session can reveal a gap in a project's CLAUDE.md instructions, and proposing an update works well while that gap is fresh. A script can do the review, provided it knows where the session transcript is. Claude Code passes along that transcript path at the moment Claude finishes responding, and the mechanism that receives it is the `Stop` hook.